Lucía, a nonprofit grant writer, has been emailing herself half-finished drafts so she can continue on another device. She started a long research task with Claude on her work laptop and expects she'll have to explain everything again from her phone on the train.

With Claude Cowork in the cloud, she won't. Cloud sessions run on Anthropic's servers and are saved to her Claude account, so they follow the account rather than the laptop. She can switch surfaces in the middle of the task by opening the same session on mobile or the web. On Pro, Max and Ultra plans, new sessions run in the cloud on every surface, though tasks started on a computer before October 6, 2026 stay there. Files in connected local folders remain reachable only while the Claude Desktop app is open on that computer.